**Q: I've got an agent session mid-task in the `openshell/` self-hosted sandbox demo from anthropics/claude-quickstarts, and I want to restart the OpenShell gateway to pick up a config edit. I suspect that would take the running sandbox down with it, so I should wait. Is that so?**

A: Yes, wait. Restarting the NVIDIA OpenShell gateway stops every running sandbox, not just one, so the demo's runbook says to restart it only when no session is live. You can tell a session's worker is done from the `start.sh` terminal, where the last line reads `[on-work] session=sesn_... worker exited rc=0, stopping shs-...`. Once nothing is live, restart the gateway:

```sh
systemctl --user restart openshell-gateway
```

On macOS the command is `brew services restart openshell`.